**Side by side: Claude Opus 4.5, Claude Opus 4.6 and Claude Sonnet 4.6 at launch**

| | Claude Opus 4.5 | Claude Opus 4.6 | Claude Sonnet 4.6 |
|---|---|---|---|
| Launch date | November 24, 2025 | February 5, 2026 | February 17, 2026 |
| Positioning | Most intelligent model at the time | Most intelligent model for complex agentic tasks and long-horizon work | Balance of speed and intelligence |
| Intended work | Advanced agents, professional software engineering, complex specialized tasks | Long-running agentic work | Everyday tasks |

Each launch had a detail that the table cannot hold. Claude Opus 4.5 made step-change gains in computer use, vision and coding while costing less than previous Opus models. Claude Opus 4.6 came with a restriction: it does not support prefilling, meaning a request cannot supply the start of the assistant's message. Claude Sonnet 4.6 supported extended thinking and improved at agentic search while consuming fewer tokens.

The two 4.6 models shared the 1M token context window. Claude Opus 4.6 received it in beta on February 5, 2026, joining Claude Sonnet 4.5 and Claude Sonnet 4, and long context pricing then applied to requests exceeding 200k input tokens. Claude Sonnet 4.6 supported the window, also in beta, when it launched. Those terms later changed: on March 13, 2026 the 1M window left beta for Claude Opus 4.6 and Claude Sonnet 4.6, at standard pricing and with no beta header.